**Q: I'm upgrading Claude Code Action to v1.0. The timeout still goes under the action's `with:` block, just renamed to `timeout-minutes`, correct?**

No, the location changes as well as the name. In Claude Code Action v0.x, `timeout_minutes` (with an underscore) was an input of the action, set under `with:`. In v1.0 that input is deprecated and replaced by GitHub Actions' own `timeout-minutes` setting (with a hyphen), which is configured at the job level, next to `runs-on`:

```yaml
jobs:
  claude-task:
    runs-on: ubuntu-latest
    timeout-minutes: 30 # Moved to job level
    steps:
      - uses: anthropics/claude-code-action@v1
        with:
          anthropic_api_key: ${{ secrets.ANTHROPIC_API_KEY }}
```

A v0.x workflow that had `timeout_minutes: 30` therefore drops that line from the action's inputs and adds `timeout-minutes: 30` to the job.